A strategy analyst at a battery manufacturer has separate AI agents reading papers, market reports, patents and news. A lead uncovered by one of them reaches the others late, because everything passes through a go-between.

Anthropic describes a similar research synthesis system in "Multi-agent coordination patterns" (April 10, 2026) to illustrate shared state, the pattern in which agents read and write a common persistent store. One agent explores academic literature, another analyzes industry reports, a third examines patent filings and a fourth monitors news coverage. The academic agent might discover a key researcher whose company the industry agent should examine more closely. Because findings go directly into the store, the industry agent can see that discovery immediately, without waiting for a coordinator to route it. Agents build on each other's work, and the store becomes an evolving knowledge base.